Scores and ratings, a composite risk scorecard, a risk engine, financials, cyber risk, ESG and diversity each show up in a tool name in one Claude plugin. The matching identifiers are `RAScoreAndRAtingsTool`, `RACompositeRiskScorecardTool`, `RARiskEngineTool`, `RAFinancialTool`, `RACyberRiskTool`, `RAESGTool` and `RADiversityTool`. All seven belong to the tool list of Dun & Bradstreet's D&B Risk Analytics plugin.